**Q: I saw something called Monta in the Claude marketplace. What is it for?**

Monta is a plugin for operating electric vehicle (EV) charging infrastructure through the Monta API. It is listed in the Claude marketplace at claude.com/marketplace/plugins/monta. The plugin works by connecting Claude to Monta's hosted MCP server, and Claude then uses the Monta MCP tools to work with the API. Through that connection a charging operator can have Claude list charge points, inspect charges or pull reports. The plugin needs Monta API credentials, and the listing says to run `/monta:setup` after installing it.